**How the Long Session plugin prepares for a fresh session**

Long Session is a plugin listed on the Claude marketplace at claude.com/marketplace/plugins/long-session. Its listing describes three jobs. The plugin tells Claude to write a handoff when the context passes a token threshold, it checks CLAUDE.md and skill files against size budgets, and it adds a measured git and handoff board at session start.

A handoff, in this plugin's sense, is a document that lets a fresh Claude Code session continue the current work without the conversation in which that work took place. The included component named "handoff" writes such a document or updates an existing one. The listing says to use it when the long-session hook reports that context is large, or before executing a plan.

The instruction to write a handoff follows a set pattern. Once the context has passed the token threshold, Long Session gives the instruction once per 50k band. It also gives the instruction before Claude runs a plan that was approved late.

Hooks are the parts of the plugin that run when a particular event occurs, and Long Session includes three of them. SessionStart runs when a session starts. UserPromptSubmit runs when a prompt is submitted. PostToolUse runs after a tool call. The plugin therefore has something that runs at the opening of a session, at the submission of a prompt, and after the use of a tool.